**Something in my pile of hooks is slowing Claude Code down. How do I tell which one?**

On Claude Code v2.1.296 or later, open the debug log (`claude --debug` writes it to `~/.claude/debug/<session-id>.txt`) and search for `Hooks:` lines that finish with a duration:

```text
Hooks: PostToolUse:Write [.claude/hooks/log-write.sh] finished with status 0 (31ms)
```

Each command hook on a tool event, `UserPromptSubmit`, `SessionStart`, `Stop`, and several other events writes one such line when it finishes, regardless of what it printed. From left to right you get the event name, a colon and the tool name or other matched value, the command in brackets, the originating plugin if there is one, the way the run ended, and the time taken. Compare the durations to find the slow hook.